**Blocking one connector in a local or SSH session of the desktop app**

Suppose a claude.ai connector, an MCP server from claude.ai, still appears in a Claude Code local or SSH session of the Claude desktop app even though it is missing from the allowlist. That is expected, since neither the allowlist nor `managed-mcp.json` filters connectors in these sessions. What can block it, starting with Claude Desktop v19.9903.0, is an entry on the denylist in managed settings.